The AWS CLI command `get-account-data-retention`, part of the `aws bedrock` group, displays the data retention mode that an account currently has on the `bedrock-runtime` endpoint of Amazon Bedrock:

```bash
aws bedrock get-account-data-retention --region us-east-1
```

If you are setting up zero data retention (ZDR) for end customers, run it before you change the mode to `none`, and write down what it returns. That value is what you restore if the change has to be undone. Retention mode setup happens in each AWS region that you use, and the example shows `us-east-1`.